**Q: I thought a PreCompact hook could only block compaction or stay out of the way. Can it influence what Claude Code puts in the summary?**

It can. A PreCompact hook runs just before Claude Code compacts the conversation, and blocking is only one of its options. If the hook exits 0 and doesn't block, Claude Code takes whatever it printed to stdout and uses that text as instructions for the compaction summary. Printing a line that asks the summary to keep the list of open tasks is one way to use it.

Watch the length. Each hook's stdout should stay under 10,000 characters, because Claude Code cuts longer output at that cap and appends a marker, so instructions past the cap are lost.